**Prefix check failures you only suspect**

The prefix check, part of preserved thinking on Claude API models such as `claude-sonnet-5-6`, fails a thinking block when something before it changed after Claude produced it. If you have no error and no report, only a suspicion, and no Claude Code, investigate with captured traffic. Save the request bodies of a conversation that includes a compaction or a tool change, then compare each body with the one before it, ignoring the new turns.